**Q: When Claude levels a textbook page for my class, what exactly lands in my hands? One big document?**

No, you receive separate files. Using Claude Opus 5.5 in Claude Cowork, a request for a deck, leveled handouts and an exit ticket returns the slide deck, each reading handout as its own .docx file, and the exit ticket worksheet. Every item is mapped to the standard you named. A short note comes with the files, listing the vocabulary simplified at each level and anything from the page that didn't fit. In Claude Academy's plate tectonics example, the note showed that Level A replaced "lithosphere" with "Earth's outer shell" and "subduction" with "one plate slides under another."